**Q: I found a RUNBOOK.md under the Zoom plugin's Linux Video SDK skill. Does the skill need it to work?**

No. The file `skills/video-sdk/linux/RUNBOOK.md`, titled "Video SDK Linux 5-Minute Preflight Runbook," describes itself as "an operational convention (recommended), not a required skill file." The skill's entrypoint is `SKILL.md`.

The runbook belongs to the partner-built Zoom plugin in Anthropic's knowledge-work-plugins GitHub repository, a Claude plugin for planning, building and debugging Zoom integrations. Its purpose is to be run before deep debugging of a Zoom Video SDK integration on Linux. It is a short checklist of things to confirm first, including credentials, lifecycle order and cleanup, and it also maps common symptoms to their likely causes.